`mcp-tunnel-3`, or whatever name you give a new Helm install of the Claude Enterprise MCP tunnel stack, shows up in three places. You use it as the release name and as the namespace, and the Secret for the certificates takes it too. Do the work in a new directory. That way the install you already have, such as one named `mcp-tunnel`, keeps its own `values.yaml` and `rendered.yaml`.